**Our repo has `.claude/commands/code-review.md`, and I just learned Claude Code ships its own code review skill. I assume I'll get two entries and the built-in one wins?**

Neither assumption holds. Claude Code includes bundled skills named `code-review` and `verify`. When a custom command file in `.claude/commands/` is named after one of them, the file's command shadows the bundled skill. With your `.claude/commands/code-review.md` in place, `/code-review` therefore refers to your command.

You won't see a duplicate either. In a Claude Agent SDK session, the init message has a `slash_commands` array, and it lists the shared name only once. The same rule covers a command file named after `verify`.